People affected by a change to Model Context Protocol (MCP) governance get time to read it and respond, because at least five days of comment must come before any vote on an amendment. Once the Core Maintainers do vote, the vote is recorded, which makes the process transparent, holds voters accountable and builds a history of governance decisions. The comment period and the recorded vote are both part of the amendment process designed in SEP-2085, "Governance Succession and Amendment Procedures", dated 2025-12-05.